Each deploy of a radio station's scheduling tool leaves one more copy of the same playlist-rules bundle in the workspace, while live requests keep using the old rules.

The deploy script calls the method that makes a new custom Agent Skill when it should add a version to the existing one. The Python SDK has a separate call for each job:

```python
import anthropic
from anthropic.lib import files_from_dir

client = anthropic.Anthropic()

# First upload: .id is the skill_id
skill = client.skills.create(files=files_from_dir("playlist_rules"))

# Later updates: .id is the version ID
new_version = client.skills.versions.create(
    skill_id=skill.id,
    files=files_from_dir("playlist_rules"),
)
```

`client.skills.create` returns an ID of the `skill_01...` kind, which goes in `skill_id` in a Messages API `container` entry. `client.skills.versions.create` returns an ID of the `skver_01...` kind, which goes in `version`. The station should store the Skill ID once and run only the second call on deploys, uploading the complete folder each time.